Ravi wants his bakery's order assistant to print a note when a request leaves for Claude and another when the reply lands. He has opened an empty function and is unsure what shape it should take.

What he needs is Anthropic SDK middleware, a function that receives the outgoing request and the next handler in the chain. Its body has three parts and ends with a return. In the Python SDK:

```python
def notes(request: APIRequest, call_next: CallNext) -> APIResponse[Any]:
    print("leaving")                # 1. on the way out
    response = call_next(request)   # 2. forward
    print("landed")                 # 3. on the way back
    return response
```

The forwarding call is the dividing line. Code above `call_next(request)` runs before the request is sent, and code below it runs once the response comes back. The function finishes by returning the next handler's response or a replacement for it.